**Leaving room for prompt growth when compacting Claude Haiku 5.5 conversations**

A prompt can jump by many tokens between two requests, so compaction has to start early enough to keep Claude Haiku 5.5 on the Messages API under 100,000 tokens, past which every token costs 5 times as much. With compaction at a token threshold, the `trigger` setting should be slightly lower than 100,000 minus that biggest jump. Anthropic compared 90,000 against the default of 150,000 using turns of 10,000 tokens and saw a 70% lower cost per request, a directional result.